**The `x-should-retry` header and the Anthropic Java SDK**

`x-should-retry` is a response header that can appear on a Claude API response with the value `true` or `false`. The Anthropic Java SDK follows it when deciding whether to resend a failed request, and it does so instead of looking at the HTTP status. With `false`, the SDK does not retry even a status such as 429 that it normally retries. With `true`, the header calls for a retry whatever the status is.